When can automatic syncing go back on? A parking-app engineer rolling back self-hosted Claude Managed Agents on Kubernetes wants to re-enable it the moment the databases are renamed, because the team relies on a tool that keeps the cluster matched to its stored configuration.

That is too early. If Argo CD or a similar tool manages the deployment, its automated sync can undo manual changes and restart components that were stopped for the database swap. It needs to be turned off before the dispatcher, sandbox pods and servers are stopped, and it stays off until two conditions hold:

- Everything is running again.
- The tool's source matches what was deployed.

For this rollback, the engineer leaves sync disabled through the renames and the restart, updates the tool's source to match the old release that is now deployed, and only then turns automated sync back on.